Ten minutes before a matinee, the box-office manager at a theater company wants Claude to stop calling an old seating-chart service. Claude is still answering questions in a Slack thread that staff opened that morning, and the manager assumes a new rule will touch only tomorrow's conversations.

It reaches the morning thread as well. The rule is a block entry, one kind of domain entry in a Claude Tag Bundle, and it refuses Claude's requests to the hosts that it names. Changes to a Bundle's domain entries arrive in both existing and new Slack threads within about a minute, so they affect work in progress. If the open thread still depends on the seating service, the block should wait until that work is done. The Claude Tag API is in beta and is available only to Claude Enterprise organizations.